`Authorization: Bearer <key>` is what a model gateway receives from a self-hosted Claude Managed Agents server on the `gateway` provider when no header has been named. A gateway that looks for its key elsewhere, in `x-api-key` for instance, needs one more line in the `inference.credentials` block of the server's settings file. That line is `send_as: { header: x-api-key }`, with `header` set to whichever header should carry the key.